Pulling text and tables out of PDFs, filling forms and merging documents are distinct tasks, and an Agent Skill that performs them should tell Claude so explicitly. An author tempted to summarize all of it as `Helps with documents` should resist, since that wording is too vague. The effective version spells out the tasks and adds when to use the Skill:

```yaml
description: Extract text and tables from PDF files, fill forms, merge documents. Use when working with PDF files or when the user mentions PDFs, forms, or document extraction.
```

This is the `description` from Anthropic's PDF Processing example.